**Where can I see the last error from sending spans to my collector?**

*So I pulled our telemetry destination from the Claude API and went digging in the `traces` object for an error message, but all I found was settings. Where does the delivery status live?*

Look under `delivery_health.traces` instead. When you call the beta organization endpoint `GET /v1/organizations/telemetry_destinations/{destination_id}`, the latest delivery results are nested there, in three fields: `last_error`, `last_error_at` and `last_success_at`. The example response shows them like this:

```json
"delivery_health": {
  "traces": {
    "last_error": "last_error",
    "last_error_at": "2019-12-27T18:11:19.117Z",
    "last_success_at": "2019-12-27T18:11:19.117Z"
  }
}
```

Comparing the two timestamps tells you whether the last error or the last success came later.